Absolute claims leave no room for error, according to the marketing-claims-review skill in the product-legal plugin of Anthropic's claude-for-legal repository: one counter-example makes them false. The skill says to research whether qualifications cure the issue in the applicable jurisdiction. Its fix patterns turn "Never goes down" into "99.9% uptime" with an SLA (service level agreement) that defines it, turn "100% accurate" into a specific, substantiated percentage tied to a benchmark, and turn "Always" and "Every" into "Typically" and "Most".